**The per-request timer and MCP task answers**

Claude Code's per-request timer limits how soon a Model Context Protocol (MCP) server must begin its reply, and it applies to task answers on HTTP servers and claude.ai connector servers. A task answer is the reply to `tools/call` that hands back a `taskId` for long-running work instead of the tool's output. That answer has to start within the timer. The server should accept the job and return the task first, and only then do the work.